Between two and four trigger scenarios should be written into a Claude Code plugin agent, and they appear in two places. A brief prose mention goes in the agent's description, while the detailed version goes in the body of the file under a heading called "When to invoke", laid out like this:

```markdown
## When to invoke

- **[Scenario A].** [Description.]
- **[Scenario B].** [Description.]
```

This split between a short description and a fuller body section comes from the implementation workflow of the agent-development skill in the plugin-dev toolkit.